Lucía, a technical writer, is using Claude Code on her laptop to reorganize a documentation site into new folders. Approving every file edit and every new directory is slowing her down, yet she doesn't want Claude running the site's publish script unprompted.

The Accept edits permission mode fits. A permission mode sets what Claude can do without asking, and in Accept edits Claude edits files and runs common filesystem commands like `mkdir` without a prompt. Outside a cloud session, it still asks for other commands that aren't read-only, so on Lucía's machine the publish script would need her approval.

That remaining prompt is tied to where the session runs. It applies outside cloud sessions, meaning sessions that don't run on Anthropic-managed VMs or an organization's self-hosted environment, so she shouldn't count on it in a cloud session.